Where does the marker go when the instructions are just a string? A developer writing a grammar checker for a magazine hit this question. The house style guide sits in `system="..."`, and he wants to flag that text specifically for reuse across articles.

To cache a system prompt manually with the Claude API Python SDK, change the shape of `system`. Pass a list of text blocks instead of a plain string. Each block is a dictionary with `type` and `text`, which gives the `cache_control` key a place to sit. This is manual prompt caching, where the developer marks chosen content blocks.

```python
import anthropic

client = anthropic.Anthropic()
response = client.messages.create(
    model="claude-opus-5-6",
    max_tokens=16000,
    system=[{
        "type": "text",
        "text": style_guide,
        "cache_control": {"type": "ephemeral"}
    }],
    messages=[{"role": "user", "content": article_draft}]
)
```

Marked this way, the entry has the default time-to-live of 5 minutes.